An operations analyst is connecting Claude to his team's MCP server and is reviewing the tool settings object for that server. He asks which settings it has and whether he must fill in all of them.

In the beta Messages API of the Claude API, that object is `BetaRequestMCPServerToolConfiguration`. It has exactly two fields:

```
allowed_tools: optional array of string or null
enabled: optional boolean or null
```

`allowed_tools` takes an array of strings, and `enabled` takes a boolean. Neither is required: each is optional, so it can be left out, and each is nullable, so it can be set to `null`. He should not confuse it with `BetaMCPToolConfig`, a separate type that configures a specific tool in an MCP toolset and whose fields are `defer_loading` and `enabled`.